`type`, `url`, `name` and `authorization_token` describe the connection to a remote Model Context Protocol (MCP) server, and they keep their place and values in `mcp_servers` when a request migrates from `mcp-client-2025-04-04`. That header belongs to the deprecated version of Claude's MCP connector, a beta Messages API feature. One of the four values gets a second use: `name` is copied into the new `mcp_toolset` object as `mcp_server_name`.

```json
{
  "mcp_servers": [
    {
      "type": "url",
      "url": "https://mcp.example.com/sse",
      "name": "example-mcp",
      "authorization_token": "YOUR_TOKEN"
    }
  ],
  "tools": [
    {"type": "mcp_toolset", "mcp_server_name": "example-mcp"}
  ]
}
```